Effort, the control for how much Claude Sonnet 5.5 thinks, has a recommended starting level for each kind of workload:

- Work that is neither agentic nor latency-sensitive starts at `high`, the Claude API default.
- Agentic coding and multistep tool use start at `medium` when the task is well specified, moving to `high` for harder or longer tasks.
- Chat and other latency-sensitive work start at `medium` or `low`, because higher effort lengthens the wait before the reply starts.

These are starting points, and effort should go up if quality calls for it.